A data engineer named Ines quits her Claude Code task overview on a Linux workstation and leaves for lunch. On her return she reads a line she had missed: `Background sessions still running will stop in about a minute. Run 'claude agents' to keep them.` She assumes that she must retype every prompt from memory.

She doesn't have to. The notice from agent view (in research preview) meant that no supervisor, the service that runs Claude Code background sessions, was alive. Because the minute passed without a new supervisor, her sessions stopped, but their saved conversations stayed on disk.

To restart one, Ines attaches to it, which means entering its full conversation, or sends it a reply. Either action restarts the session from its saved conversation. From the shell, she can attach using the session's short ID:

```bash
claude attach <id>
```